**I assumed Anthropic keeps my shell alive between API calls when I use the bash tool. So why does my working directory reset every turn?**

Anthropic doesn't hold that shell. The Claude bash tool is a client tool, and its session state lives on your side: maintaining the shell session between turns is your application's responsibility. A new shell for each call loses the working directory and environment variables. Keep one bash process running and send every command to it. In Python, these commands then build on each other:

```python
commands = [
    "cd /tmp",
    "echo 'Hello' > test.txt",
    "cat test.txt",  # The session is still in /tmp
]
```